Retiring a static Claude API key without an outage means deleting it last. Leave `ANTHROPIC_API_KEY` set while you configure federation alongside it and check that the rule for trusting JWTs matches your workload's token. At that stage `ant auth status` still shows the key winning, since it outranks the federation tiers. Next, remove the variable from every injection point and repeat the command to see federation take over. After the workload is running on its federated token, delete the key at `platform.claude.com/keys/api-keys` in the Claude Console. That sequence completes a migration to Workload Identity Federation.